**Browser tabs that close when Claude is finished with them**

If a browser tab that Claude opened closes after Claude has no further use for it, that is intended behavior. The cleanup of no-longer-needed tabs was introduced on August 4, 2026, as part of Claude Code 2.1.221. The feature that opens and then closes these tabs is Claude in Chrome.